Whenever the brand team revises its advertising guidelines, a developer translates each new sentence into if-statements by hand, and typos in that logic slip through.

The compiler stage of the content moderation pipeline in the Claude Cookbook guide "Content policy enforcement with Claude" takes over that translation. It calls Claude once per policy change, not once per ad, and turns each policy clause into rules over the fields of the extraction schema, the developer-written list of typed facts about a piece of content. A static validator checks the compiled rules, and the guide compiles with a validator-driven repair loop. The Python notebook imports these functions from the two modules that ship beside it:

```python
from engine import evaluate, validate_document
from pipeline import compile_policies, compile_single_rule, extract_fields
```

Clauses that map to no field and no judgment appear in the ruleset's `uncompilable` list instead of being dropped.